**I'm the only lawyer covering AI governance here and I honestly can't see what tools people use. How does the ai-governance-legal plugin suggest I find the unapproved AI?**

The plugin's cold-start interview points to two places. For tools that employees adopted informally, it suggests checking with IT for SaaS spend, browser extension usage and DLP (data loss prevention) alerts. For AI features inside vendor products, such as scoring in a CRM or screening in an HR platform, it suggests asking the vendors directly, and it supplies the wording:

"Does your product use AI or machine learning for any feature we've enabled?"

Both steps belong to the interview's shadow AI discovery, which comes after the formal tool inventory and looks at what is in use beyond the approved list.